**Code review: settings handling after a Claude Agent SDK for TypeScript upgrade**

The pull request moves the app from a version before 0.3.281 to 0.3.302. Four comments follow.

**1. Reading attribution.**

```ts
const commitText = settings.attribution.commit;
```

Version 0.3.281 changed the `attribution` field of the `Settings` type to `boolean | {...}`. Code that reads `commit` from returned settings needs a type narrow:

```ts
if (typeof settings.attribution === 'object') {
  const commitText = settings.attribution.commit;
}
```

**2. The Ultracode toggle.** The UI assumes that `applyFlagSettings({ ultracode: true })` raises effort to `xhigh`. Since 0.3.284 it keeps the current effort level. Note also that sending an `effortLevel` that changes the level without `ultracode` turns Ultracode off. Drive the toggle from `getSettings()`: `applied.ultracodeAvailable` says whether the session can run Ultracode, and `applied.ultracodeRequested` says whether it is requested, regardless of whether it is in effect.

**3. Resetting the thinking budget.** The reset handler sends the `set_max_thinking_tokens` control request with no `max_thinking_tokens`. From 0.3.283 that leaves the budget unchanged. Send `null` to return to the session default.

**4. No `permissionMode` in the options.** Version 0.3.286 left an omitted value to Claude Code, so a settings `defaultMode` applied, and sessions on third-party providers or with telemetry off started in auto mode like `claude -p`; manual approvals required `permissionMode: 'default'`. Version 0.3.302 changed that: on third-party providers, with telemetry off or on a fresh install, omission starts in `default` mode. If this app wants auto mode there, it must pass `permissionMode: 'auto'`.